A Go service gets text out of a response from Claude in Amazon Bedrock with a type assertion on each content block, after sending `anthropic.MessageNewParams` to the `bedrock-mantle` endpoint. The program below prints the first text block.

```go
import (
	"context"
	"fmt"

	"github.com/anthropics/anthropic-sdk-go/v2"
	"github.com/anthropics/anthropic-sdk-go/v2/bedrock"
)

func main() {
	ctx := context.Background()
	client, err := bedrock.NewMantleClient(ctx, bedrock.MantleClientConfig{AWSRegion: "us-east-1"})
	if err != nil {
		panic(err)
	}

	message, err := client.Messages.New(ctx, anthropic.MessageNewParams{
		Model:     "anthropic.claude-opus-5-5",
		MaxTokens: 1024,
		Messages: []anthropic.MessageParam{
			anthropic.NewUserMessage(anthropic.NewTextBlock("What is a goroutine?")),
		},
	})
	if err != nil {
		panic(err)
	}

	for _, block := range message.Content {
		if textBlock, ok := block.AsAny().(anthropic.TextBlock); ok {
			fmt.Println(textBlock.Text)
			break
		}
	}
}
```

The function that builds the client, and returns an error alongside it, is `bedrock.NewMantleClient`. It arrives with `go get github.com/anthropics/anthropic-sdk-go/v2/bedrock`.